**Stopping a single action while a mod keeps running in Claude Code**

A user's mod (a code-running plugin) may be acceptable overall but make one call an organization wants to watch or prevent. A policy mod handles this by hooking the event that shares the call's name, which works for most, though not all, mods API calls. To see other mods writing files through `$.fs.write`, it registers for `fs.write`. After confirming which mod is behind the call, the JavaScript hook rejects just that call by returning:

```javascript
return { deny: 'your reason' }
```